Organization settings > Groups is where a Claude Enterprise admin controls a group's visibility. Groups are visible only to admins by default. An admin changes this by opening a group there and choosing three things: who can discover the group, who can share with it, and who can see its members.